Rafael's integration team relies on calendar reminders to track when their keys run out, and he would rather have a weekly job compute it. For Compliance API keys, Anthropic's Compliance API returns the needed data from `GET /v1/compliance/organizations/{organization_id}/settings`, the effective organization settings endpoint. In its example response, each entry of the `api_keys` array includes these three fields among others:

```json
{
  "created_at": "2019-12-27T18:11:19.117Z",
  "is_active": true,
  "expires_at": "2019-12-27T18:11:19.117Z"
}
```

Both `created_at` and `expires_at` are date-time strings rather than numbers, so his job parses them as timestamps before comparing them with today's date. The `is_active` field is a boolean, which he can filter on directly. Entries arrive ordered by creation time ascending, so Rafael sorts by `expires_at` himself.